# Session resources in Claude Managed Agents (Go SDK)

A Managed Agents session can receive files when it is created, but it can also gain and lose them later. A file attached to a session is a *resource*, and the Anthropic Go SDK manages resources through the beta namespace `client.Beta.Sessions.Resources`. Three methods cover the life of a resource on an open session.

**Add.** `Add` takes the session ID and the ID of a file that has already been uploaded. It returns a resource with its own identifier, which starts with `sesrsc_` and differs from the file ID.

**List.** `List` also takes the session ID. The result holds its entries in `Data`, and every entry exposes an `ID` and a `Type`.

**Delete.** `Delete` detaches a resource, and its signature breaks the pattern. The positional argument is the resource ID, while the session ID moves into the params struct as `SessionID`.

```go
resource, err := client.Beta.Sessions.Resources.Add(ctx, session.ID, anthropic.BetaSessionResourceAddParams{
    BetaManagedAgentsFileResourceParams: anthropic.BetaManagedAgentsFileResourceParams{
        FileID: file.ID,
    },
})
if err != nil {
    panic(err)
}
fmt.Println(resource.ID) // "sesrsc_01ABC..."

listed, err := client.Beta.Sessions.Resources.List(ctx, session.ID, anthropic.BetaSessionResourceListParams{})
if err != nil {
    panic(err)
}
for _, entry := range listed.Data {
    fmt.Println(entry.ID, entry.Type)
}

if _, err := client.Beta.Sessions.Resources.Delete(ctx, resource.ID, anthropic.BetaSessionResourceDeleteParams{
    SessionID: session.ID,
}); err != nil {
    panic(err)
}
```

Three identifiers appear in this sequence. `file.ID` names the upload and is used only when attaching. `session.ID` says which session is meant. `resource.ID` names the attachment itself, and it is the value to keep when the program intends to detach the file afterwards.